A graduate student had an AI agent write a long proof and gave a second agent the whole transcript to check. The checker approved it, but her advisor found a flaw. She wonders why the check failed.

The math-olympiad skill, part of the math-olympiad plugin in Anthropic's `anthropics/claude-plugins-official` repository, treats this as the main risk in proof checking. Its step 3, "Clean the solution", is labelled "context isolation — the #1 lever". Context isolation means that the verifier, the agent that checks a proof, is kept away from the solver's thinking trace. The skill's reasoning is that the trace biases the verifier toward agreement, because a long chain of reasoning reads as supporting evidence even when the conclusion is wrong. So the trace is removed before any verification, and the verifier receives only the problem statement and the clean final argument.